Two game studios merge. One reaches Claude through Amazon Bedrock, the other through Microsoft Foundry, and a shared tool must now turn playtesters' notes into bug records of one fixed shape. The lead developer worries that schema-shaped replies might be missing, or only experimental, on one side.

Claude's structured outputs, which make a response follow a JSON schema sent as raw JSON with the request, are stable on both. The full set of platforms, each with stable status, is:

- Claude API
- Amazon Bedrock, including bedrock-runtime
- Claude Platform on AWS
- Claude Models on Google Cloud, both Anthropic managed and Google managed
- Microsoft Foundry

Both teams can therefore rely on the feature with a supported model, such as `claude-opus-5-6`. The bug-record schema needs `additionalProperties` set to `false` on every object and no unsupported features, which return a 400 error.